**Check the context first: Lydia Hallie's advice for Claude Code**

Lydia Hallie, a member of technical staff on the Claude Code team, advises in her July 7, 2026 article that the first response to a wrong result should be to examine the context provided, not to adjust the model or effort setting. She suggests asking whether the prompt is too vague, whether Claude is connected to the right tools, and whether it has the right skills. When a user finds themselves raising effort on a task that shouldn't need it, the fix is often upstream: in the context, the CLAUDE.md file, or how the task is scoped.